**Auto-approving an MCP server's tools with a wildcard**

Trying to approve everything at once with `allowed_tools=["*"]` or `allowed_tools=["mcp__*"]` has no effect in the Claude Agent SDK. Those patterns name no server, so they are ignored and no call is auto-approved by them. Wildcards work in allow rules one server at a time. To approve all tools from a configured `puppeteer` server, write `mcp__puppeteer__*`. To approve just the `get_` tools from a configured `github` server, write `mcp__github__get_*`. Both begin with the required literal prefix `mcp__<server>__` and go in `allowed_tools` (Python) or `allowedTools` (TypeScript).